An operations manager at a multi-strategy fund is setting up a portfolio analytics tool inside Claude for three teams. He needs to know what each person must have before starting, and what each of them will be able to see once connected.

The Omega Point connector for Claude has one stated prerequisite: an Omega Point account. Users authenticate with their own credentials, and each user sees only the data they are entitled to. In practice, the manager confirms that his analysts have Omega Point access, and each analyst signs in with personal credentials when using the connector. What an analyst can explore through Claude, such as exposures or attribution, is limited to the data that analyst is entitled to. The connector is added through the "Add to Claude" link on Omega Point's Claude marketplace listing.